At a craft brewery, a Go service lets brewers ask Claude about fermentation tanks. It was built with `NewToolRunner` and `RunToCompletion(ctx)`, so brewers see only the final message. They would like to follow along instead.

The Claude Go SDK's tool runner is a beta helper that executes Claude's tool calls, and it has a separate constructor for streaming: `client.Beta.Messages.NewToolRunnerStreaming`. Ranging over `runner.AllStreaming(ctx)` yields one stream of events per API call, and each stream is ranged over in turn. Both loops return an error, and both errors need checking.

```go
client := anthropic.NewClient()
ctx := context.Background()
// tankStatus is a tool defined with the SDK's helpers
runner := client.Beta.Messages.NewToolRunnerStreaming(
	[]anthropic.BetaTool{tankStatus},
	anthropic.BetaToolRunnerParams{
		BetaMessageNewParams: anthropic.BetaMessageNewParams{
			Model:     anthropic.ModelClaudeOpus5_6,
			MaxTokens: 1024,
			Messages: []anthropic.BetaMessageParam{
				anthropic.NewBetaUserMessage(anthropic.NewBetaTextBlock("Is tank 2 ready?")),
			},
		},
	},
)

for events, err := range runner.AllStreaming(ctx) {
	if err != nil {
		log.Fatal(err)
	}
	for event, err := range events {
		if err != nil {
			log.Fatal(err)
		}
		fmt.Println(event)
	}
}
```